Inspecting one request from a houseplant-care assistant, its developer finds four kinds of bulk: navigation menus from nursery web pages, oversized leaf photos, dozens of unused tool descriptions and long raw outputs from repeated lookups.

Claude Platform has an input-trimming lever for each. Dynamic filtering in the web fetch tool keeps boilerplate out of fetched pages. Image resizing right-sizes vision inputs such as the photos. Tool search with deferred loading loads a tool definition only when it is needed. Programmatic tool calling lets Claude run several tool calls from code, so that only the filtered result enters the context.

These levers interact with the prompt cache and with each other. The developer should judge each by its net effect on cost and use cache diagnostics to confirm that the cached prefix survives the change.